**Catching plugin file errors before you push**

Syntax and schema mistakes in a plugin's manifest or component files can be found locally, before any commit reaches GitHub. A clean result is the message `✔ Validation passed`, meaning everything parsed. A failing result tells you which field to correct. The check comes with Claude Code and takes the plugin folder as its argument, as in this run on an example plugin named `expense-reports`:

```bash
claude plugin validate ./expense-reports
```